A synced plugin in Claude Code is one that was installed on your claude.ai account and then appeared in Claude Code at the next session start. Plugins added from the directory on claude.ai arrive this way too. The sync runs in one direction only: a plugin that you install from the Claude Code command line isn't added to your claude.ai account.